**Q: Where does the advisor go in a Claude Managed Agents config, and do I list it by agent ID the way I list subagents?**

It goes in the agent's `multiagent` block, next to `workflows` and `subagents`, but it takes no agent IDs. The `advisor` setting has no agent list. When you enable it, you must give it a `model`, which the agent can consult for guidance while doing the work itself:

```json
{
  "multiagent": {
    "type": "multiagent_20261001",
    "workflows": { "type": "enabled" },
    "subagents": { "type": "disabled" },
    "advisor": { "type": "enabled", "model": "claude-opus-5-6" }
  }
}
```

The three settings are switched on or off independently, which is why this block can enable workflows and an advisor with delegation off. Managed Agents is in beta. On Amazon Bedrock, neither advisor models nor the `multiagent_20261001` type is available.